A real estate platform wants cheaper listing descriptions from Claude. A teammate reports that turning the model's effort down did no harm in the company's email sorter and suggests shipping the same setting tomorrow. The result may not transfer. The effort parameter, set with `output_config.effort` in the Claude Messages API, controls how many tokens Claude spends on a response, and its impact varies with the type of task. Performance should be evaluated on the specific use case before deployment. For this team that means taking a sample of real property records, generating descriptions on the production model at several levels such as `low`, `medium` and `high`, and comparing quality, response time and cost. The level that ships is then chosen from evidence about listings and not about email.